**Briefing for the approver of a preserved-thinking migration**

You are signing off on work that stops a Claude API integration from invalidating earlier reasoning. On models with preserved thinking, such as Claude Fable 5.2 and Claude Haiku 5.5, editing an earlier turn costs the thinking blocks after the edit or fails the request. Four parts of the report need your judgment.

*Changes.* Expect numbered diffs, listed in the order they go in. A diff covers exactly one cause and reports break share (the fraction of conversations that lose reasoning) before and after. Its tag tells you how far to trust it: *applied and measured*, *proposed*, or *needs an eval*.

*Causes measured and decided.* Some edits cannot be rewritten so that they only append to the conversation. Those get no numbered fix. The entry states what was measured, what keeping the edit costs, and which setting was picked, `"error"` or `"drop_block"`.

*Reasoning lost by routing.* This loss has a different origin from the history edits listed under "Causes found". A conversation was sent to a model that cannot read its thinking, which is reported as `model_binding_mismatch`. Look for the conversations and turns involved and for a recommended routing decision.

*The ending.* One section says where the production setting, the CI replay and the alert were configured. The production setting needs your explicit approval, and `"error"` must not go to production while a measured cause stays unfixed. The final section lists what the team still needs from you, perhaps a measurement budget or a prerequisite eval. It may instead say "no changes recommended", which is a legitimate way to close.